DMs and private channels have a proper use in Claude Tag: a DM is right for work that is only yours, and a private channel is right for work that is only a group's. The pitfall is using them for everything else. Doing so keeps work private that did not need to be, where a public channel would have let others use it.